**Our provisioning pipeline creates the Azure key with the CLI. Can it also handle the Claude half?**

On Claude Platform it can. The Admin API is the scripted route for adding a customer-managed encryption key (CMEK) and attaching it to a workspace, and you use it in place of the Claude Console's Data retention page. Keep the Azure work ahead of it in the pipeline: the Key Vault key with its `anthropic-org-<ORGANIZATION_UUID>=true` tag, Anthropic's service principal, and the role assignment on the key.

Treat the attach step with care when you automate it. Attaching a key to a workspace can't be undone, the key can't be removed or replaced later, and Anthropic can't recover the protected data if the key is deleted.